**Q: What happened to Claude Dashboards? I built several with it, and now people keep saying "Claude Data." Do I have to rebuild everything?**

No rebuild is needed. Claude Data is the current name for what used to be called Claude Dashboards, and the dashboards you made under the old name keep working. Dashboards are one of the things Claude Data makes: it turns questions about your company's data into dashboards, data stories, narrated short videos, and letters, with Claude writing the queries against a data warehouse or app you've connected. When a colleague mentions Claude Dashboards and another mentions Claude Data, they are talking about the same product under its earlier and later names.